`connect_database()` may no longer make `query` and `list_tables` appear in later `tools/list` results under SEP-2567 (created 2026-03-11), because Model Context Protocol (MCP) servers cannot mutate lists as a side effect of other requests. For the same effect, the server lists `query` and `list_tables` unconditionally and has them take a `connection_id` argument returned by `connect_database()`. The dependency is expressed in each tool's input schema and description. A `query` call lacking a valid `connection_id` fails with an error directing the model to call `connect_database()` first.